Kwame administers software for a small book publisher that uses Claude on a Team account. His director has asked him which Microsoft tools Claude could use to make changes, and how to keep some of them switched off.

The place to look is Connectors. Anthropic's changelog notice "Microsoft 365 connector write tools turning on by default," aimed at IT and admins, says that write tools can be reviewed in Connectors and that any the organization wants off can be blocked there. The timing matters: starting December 9, off-by-default write tools that no admin has blocked will gradually turn on with "Always ask" for eligible Team and Enterprise organizations that first added the connector before November 9, while a blocked tool stays Blocked. One warning applies before Kwame saves. Saving takes effect at once, so unblocked tools turn on, and members' earlier "Always allow" choices can take effect, meaning Claude may stop asking.